**Runbook: replacing the Compute Engine default service account before Claude API federation**

*When to use this.* A Cloud Run service is about to use Workload Identity Federation (WIF), which exchanges a Google-signed identity token for a short-lived Claude API access token, and the service turns out to run as the Compute Engine default service account. Federation calls for a user-managed Google service account instead.

**1. Attach a dedicated account.**

```bash
gcloud run deploy my-service \
  --service-account inference-worker@my-project.iam.gserviceaccount.com
```

Nothing else needs enabling on the Google side for Cloud Run, Cloud Functions, App Engine or Compute Engine, since Google issues identity tokens automatically to a workload that has a service account attached.

**2. Produce a token to inspect.** The gcloud CLI prints one with the Anthropic audience and the email address included:

```bash
gcloud auth print-identity-token \
  --audiences="https://api.anthropic.com" \
  --include-email
```

**3. Record both identifiers.** A federation rule, which tells Anthropic which token claims to accept, should match on `email` and on `sub`. The first is the address that people read. The second is the account's opaque numeric unique ID, which Google never reuses. This command looks it up:

```bash
gcloud iam service-accounts describe inference-worker@my-project.iam.gserviceaccount.com --format='value(uniqueId)'
```

**4. Hand off to the right person.** The remaining work happens on the Anthropic side and requires permission to create service accounts, federation issuers and federation rules in the Claude Console for the Anthropic organization.